When an Owner revokes the correct tunnel's setup tokens after a domain or ID fix, a Claude Enterprise MCP tunnel deployed with Helm needs one more action in the Kubernetes cluster. That same cleanup step, which is always performed, includes removing a Secret wherever one is present. The Secret to delete is `tunnel-setup`. For a tunnel still in research preview, the step is valid from release 3.0.0 onward.